**Q: I'm new to this. Do I have to write my own scoring criteria before Claude can screen resumes with the Small Business plugin?**

A: Not usually. The hiring-screener skill in Anthropic's Small Business plugin gets its rubric, the list of what the job requires, from three places in order of preference. The first choice is the `job-post-builder` skill, which produces the post, the structured interview guide and the scoring rubric together, so if it ran, the rubric already exists and is already agreed. The second is deriving it from your job post: Claude pulls out every stated requirement, responsibility and preference and shows the list back to you for correction. The last is building it with you in fifteen minutes of questions, which is used only when there is no post.